**Can a long-running custom tool get cancelled partway through in a self-hosted environment? How would my code find out?**

Yes. When you serve managed-agents sessions from a self-hosted environment with the Anthropic TypeScript SDK's beta helpers, an interrupt or the 325 s limit can cancel a tool call. Your tool learns about it through `context?.signal`, where `context` is the second argument of its `run` function. Honor that signal, for example by passing it along to your own async work:

```ts
const reportTool = betaZodTool({
  name: 'build_report',
  inputSchema: z.object({ id: z.string() }),
  description: 'Build a report',
  run: async (input, context) => buildReport(input.id, context?.signal),
});
```

Here `betaZodTool` is the SDK's helper for Zod-based tools, and `buildReport` is your own function, which should stop when the signal aborts.